**Sorting interleaved event notifications in an MCP client**

When several push subscriptions are open at once, a Model Context Protocol client has to work out which one an incoming notification belongs to. On stdio this cannot be done by connection, since a single stdout carries every stream. The Events extension proposal, SEP-3415 (created 2026-10-05), solves it by echoing the JSON-RPC `id` of the originating `events/stream` request on every `notifications/events/*` message. The client reads that value from the field below, which is the core protocol's correlation key for subscription streams.

```
params._meta["io.modelcontextprotocol/subscriptionId"]
```